Moving a Ruby laundromat-loyalty app to a new host, a developer exports the Claude API key there and wonders what else the client needs in order to authenticate.

With the Anthropic Ruby SDK, the `ANTHROPIC_API_KEY` environment variable is the default source of the key, so these two lines are equivalent:

```ruby
anthropic = Anthropic::Client.new(api_key: ENV["ANTHROPIC_API_KEY"])
anthropic = Anthropic::Client.new
```

The kind of key decides whether more is required. If it is a personal or service account key scoped to the organization, requests must also carry the workspace ID in the `anthropic-workspace-id` request header, and the SDK has a per-request option for selecting a workspace. API keys are not the only route: Workload Identity Federation is another authentication option on Claude Platform.